A hotel group puts Claude Desktop on shared back-office computers. Its IT manager, Leila, wants each machine to download its settings without every receptionist signing in first.

Claude Desktop on third-party (3P) deployments allows this through request headers on the bootstrap fetch, the request that pulls configuration from the server at `bootstrapUrl`. She can supply fixed headers with `bootstrapHeaders` or have an executable print them with `bootstrapHeadersHelper`. Both keys exist since version 1.32885.1 and go in an MDM profile or the local configuration file.

The condition is that `bootstrapOidc`, the key that names an OpenID Connect identity provider, stays unset. The app then treats the headers as sufficient authentication and requires no per-user sign-in for the bootstrap fetch. If a per-user sign-in also runs, its token takes priority over the helper's value for the `Authorization` header, and the server receives the user's token there.